# Admin questions about OpenTelemetry export for Claude Cowork

*These answers apply to Team and Enterprise plans.*

**Where is the export configured, and what happens to our token?**
In **Organization settings > Cowork**, supply the collector URL as the OTLP endpoint, pick HTTP/JSON or HTTP/protobuf as the OTLP protocol, add authentication headers such as a bearer token, and save. Events flow right away. Anthropic's servers keep the authentication headers encrypted at rest.

**We never set `otlpContentCapture`. Why do some events contain prompt text?**
`otlpContentCapture` is the device policy that controls content capture. Certain older Claude Desktop versions send content, which can include prompt text, Claude's responses, and tool inputs, when it is unset. Updating moves them to metadata only. Before then, on versions that support the policy, setting it to the empty list `[]` turns content off.

**Which sessions does the policy govern?**
It governs Cowork sessions started from Claude Desktop, running locally or in the cloud. Sessions begun on the web or in the mobile app, scheduled tasks running in the cloud, and chats that Claude moves into the cloud where chat and Cowork are unified all carry metadata only.

**Where do tool inputs appear?**
When capture includes tool details, command arguments, file paths, and other inputs arrive in `tool_input` and `tool_parameters`. Sensitive values can be among them, so plan retention and access accordingly.

**Is there an audit trail that also spans Claude Code?**
The Compliance API provides one, with each session attributable to an individual user. It covers Claude chats, Cowork (via Claude, Claude Desktop, and Claude Mobile), and Claude Code (via CLI and Claude Desktop), and it can run in parallel with OpenTelemetry.